Chloe wrote a settings file for the sandbox runtime but saved it under a slightly wrong name. She ran `srt claude`, saw no error, and concluded her rules were active.

They weren't. When `~/.srt-settings.json` is absent and no `--settings` flag is given, the sandbox runtime (`@anthropic-ai/sandbox-runtime`, a beta research preview that isolates the whole Claude Code process) launches anyway on its defaults. Network access is blocked, and writes are limited to built-in runtime paths such as `/tmp/claude`, `~/.npm/_logs`, and `~/.claude/debug`.

An error-free launch therefore says nothing about whether her settings loaded. Chloe should confirm the file sits at exactly `~/.srt-settings.json`, or pass it with `--settings`. With that flag, the runtime refuses to start if the named file doesn't exist.